A live service may need its requests to go through even when `system` or `tools` changed after compaction and the thinking in kept turns became invalid. The Claude API can discard the affected blocks and continue, recording each in `input_transformations` with `reason: "prefix_binding_mismatch"`; a `path` inside a kept turn identifies thinking whose condition didn't hold. On a model with preserved thinking such as Claude Fable 5.1, and with the `thinking-binding-controls-2026-08-01` beta header, the value to set is `"drop_block"`, shown here in Python:

```python
thinking = {
    "type": "adaptive",
    "block_binding": {"prefix_mismatch_behavior": "drop_block"},
}
```